**Managing access links for a Zoom event**

A new access link for a Zoom event is made with POST (`createEventAccessLink`), and existing links are listed with GET (`getEventAccessLinks`), both at `/zoom_events/events/{eventId}/access_links`. Handling one link requires its ID in the path:

```
/zoom_events/events/{eventId}/access_links/{accessLinkId}
```

There, DELETE removes the link (`deleteEventAccessLink`), GET reads it (`GetEventAccessLink`) and PATCH updates it (`updateEventAccess`). In the Zoom Events API inventory of the Zoom plugin in Anthropic's `knowledge-work-plugins` repository, these operations sit under the Event Access tag.